At a logistics company, an IT administrator named Tomás has fixed which Sonnet model the developers use in Claude Code. Now the model menu shows a long raw identifier, and colleagues keep asking him what it is.

That happens when Claude Code does not recognize the pinned ID. With no display name set, a row in the `/model` picker shows the model's name if Claude Code recognizes the pinned ID, and the pinned ID otherwise. Three environment variables set a readable name: `ANTHROPIC_DEFAULT_OPUS_MODEL_NAME`, `ANTHROPIC_DEFAULT_SONNET_MODEL_NAME` and `ANTHROPIC_DEFAULT_HAIKU_MODEL_NAME`. Tomás adds the Sonnet one under `env` in `settings.json`, next to the variable that pins what the `sonnet` alias resolves to:

```json
{
  "env": {
    "ANTHROPIC_DEFAULT_SONNET_MODEL": "<sonnet-model-id>",
    "ANTHROPIC_DEFAULT_SONNET_MODEL_NAME": "Team Sonnet"
  }
}
```

The picker row for the pinned Sonnet model then reads "Team Sonnet".